When someone submits a review or edits a pull request, the pull request review crew (anthropics/claude-quickstarts) tallies approvals afresh if enforce mode is on and takes no action if it is off; the job behind this is recount. A comment beginning with `/crew dismiss` triggers a different job, dismiss. Inside a merge queue, the job that runs is queue. All three are defined in the crew's GitHub Actions workflow, `review.yml`.